**Q: My slide has a grid of numbers lined up with pipe characters and tabs. It looks like a table, so that counts as one, right?**

Not under the pitch-deck skill in the Pitch Agent plugin of Anthropic's financial-services GitHub repository, which guides Claude in filling investment banking pitch deck templates. The skill lists text-based "tables" among its critical anti-patterns. The term covers table-like content built from pipe characters (`|`), tabs or spaces in place of an actual PowerPoint table object. According to the skill, such text is not a table at all, for three reasons: its columns will never align properly, it cannot be formatted consistently, and it looks unprofessional.